This `grep` command searches stored Claude Desktop on third-party (3P) logs for the test prompt `Run this command: echo laptop1-capture-check`, which checks whether a device's content capture sends prompts and tool inputs:

```bash
grep -rohE '(prompt|tool_input)"[^}]*laptop1-capture-check' \
  /var/log/claude-otlp | sort -u
```

Run it in a terminal on the OpenTelemetry Collector's host, about ten seconds after Claude replies. If the prompt used a name other than `laptop1`, put the same name in the search.